Active correction harvesting is the step that, according to Anthropic's data team, closes the validation loop for its Claude-based analytics agent. A scheduled agent scans stakeholder channels every few hours for correction language, meaning remarks like "that's the wrong table." It then drafts a one-line fix to the relevant reference doc and opens a PR tagged to the domain owner. The team's June 2026 article adds that the same corrections feed back into the offline eval set.